**Schema validation versus path validation**

Schema validation confirms that a Claude API tool input matches its `input_schema`, for instance that `path` is a string. It says nothing about where the path points. A `path` supplied by the model is untrusted output, so a Python file-writing tool needs a second check that confines it to a project root before any write takes place.

```python
from pathlib import Path

ROOT = Path.cwd().resolve()

def safe_target(path):
    target = (ROOT / path).resolve()
    if not target.is_relative_to(ROOT):
        raise PermissionError("path is outside the project root")
    return target
```